**`agent.message` and the three tool-use events (List Events, Amazon Bedrock, beta)**

Four event types in the Managed Agents List Events response on Amazon Bedrock record what the agent said or called:

- `agent.message` is an agent response in the session conversation.
- `agent.tool_use` is emitted when the agent invokes a built-in agent tool.
- `agent.mcp_tool_use` is emitted when the agent invokes a tool provided by an MCP (Model Context Protocol) server.
- `agent.custom_tool_use` is emitted when the agent calls a custom tool.

Each value can be passed in the `types[]` query parameter to filter results.